An object with `"type": "federation_rule_workspace"` represents one workspace in which a federation rule is enabled. In Anthropic's example response it identifies the workspace with `workspace_id` and `workspace_name`, identifies the rule with `federation_rule_id`, and also includes `created_at` (a timestamp such as `"2024-10-30T23:58:27.427722Z"`) and `created_by_actor_id`. Objects of this shape fill the `data` array that the Claude API's beta List Federation Rule Workspaces endpoint returns.